Claude Security, the beta vulnerability-scanning capability in Claude.ai for Claude Enterprise accounts, is powered by Anthropic's full family of models. That family includes Claude Mythos. Using Claude Security does not require access to the Cyber Verification Program, so an Enterprise organization that meets the feature's other prerequisites can scan its code without holding that access.